An appliance maker offers its product manuals on an MCP server as resources, meaning read-only documents that a person can attach. Developer Camille is building a customer-support app with the Claude API, and in testing Claude can't get at the manuals. Her app reaches the server only through the MCP connector.

The MCP connector is a beta feature that handles the connection to an MCP server, and it currently supports only tools. Her app therefore can't use the manual resources. When an app connects only this way, any data Claude needs has to be offered as a tool.

Camille adds a tool to the MCP server that returns a manual, which Claude can call while answering a question. A room booking app built on the connector would likewise use a tool that returns an agenda instead of an agenda resource.